The quiet period is the fifth and last step of a Claude Tag session in Slack, coming after Claude posts its result. During it, the sandbox (the isolated working environment built for the thread) is released, while the Slack thread itself persists. A new reply in the thread rebuilds the sandbox and starts the session loop again.